Member sign-out, the beta Admin API operation at `POST /v1/organizations/users/{user_id}/sign_out`, ends each OAuth token issued to a member for the Claude Enterprise organization that sends the request. Which app holds the token makes no difference: Claude Code and third-party apps are treated alike, and each has to sign in again. The cutoff is almost always immediate. At the longest, a token stops working within an hour.